A project hosted on Vercel, AWS, GCP or Cloudflare can have its stack detected automatically when it is onboarded to Firetiger from Claude Code. The same guided flow goes on to connect integrations, add OpenTelemetry instrumentation to the code and create a monitoring agent, so all four steps happen together. In the Firetiger plugin, the slash command that launches this flow is `/firetiger:setup`.